Before uploading her first spreadsheet to a new research tool, a soil scientist is curious whether her conversations and files are handled under separate rules from her ordinary Claude chats.

They are not. Claude Science runs in Claude, so its chats and files are stored under the same data policies as the rest of the user's Claude account. What that means depends on the plan. On Team and Enterprise plans, Anthropic by default does not use inputs or outputs to train its models. On Free, Pro, Max and Ultra plans, users can view their settings at Settings > Privacy. If she has an individual Pro subscription, that menu is where she looks; if her department uses a Team plan, the default of no training on inputs or outputs applies.